**Questions and answers about "Claude with Amazon Bedrock"**

*Where is this course offered?*
It is on Claude Academy, at academy.claude.com, under the title "Claude with Amazon Bedrock".

*What subjects does it teach?*
The modules address agents, the Model Context Protocol (MCP), features of Claude, Retrieval Augmented Generation, tool use, prompt engineering, prompt evaluations, and working with the API.

*Does a course about Amazon Bedrock include anything on Claude Code?*
Yes. The Agents module opens with a lesson showing Claude Code in action and includes another on parallelizing Claude Code. Lessons on enhancements with MCP servers and on automated debugging sit in the same module.

*Is Computer Use covered?*
Two lessons in the Agents module deal with it: one named "Computer Use" and one named "How Computer Use works". The module then closes with a lesson on the qualities of agents.

*How many quizzes are there?*
Eight. The last one is the final assessment.

*Where does the MCP quiz fall, and how long is it?*
The Quiz on Model Context Protocol is quiz 7 of 8, placed between the MCP review and the "Claude Code in action" lesson. It takes roughly 6 minutes.

*Is there recognition for finishing?*
The course offers a completion badge.